**Attachment list looks short. Am I missing some?**

*One call to the Claude Compliance API's project attachments endpoint gave me fewer items than I expected.*

A single request returns one page:

```bash
curl --fail-with-body -sS -G \
  "https://api.anthropic.com/v1/compliance/apps/projects/{project_id}/attachments" \
  -H "x-api-key: $ANTHROPIC_COMPLIANCE_ACCESS_KEY" \
  -H "anthropic-version: 2026-10-21"
```

Look at `has_more` in the response. While it is `true`, repeat the request with the opaque `next_page` token as the `page` query parameter. A short or even empty page doesn't mean you've finished, so stop only when `has_more` is `false`. A final page ends like this:

```json
{ "has_more": false, "next_page": null }
```

The call needs a Claude Enterprise Compliance Access Key with `read:compliance_user_data`.